**Amazon Bedrock's exception for `computer_20251124`**

`computer_20251124`, the earlier computer use tool, is accepted on Amazon Bedrock by both Claude Fable 5.2 and Claude Mythos 5.2. Everywhere else, Claude Fable 5.2 returns a 400 error for it and the `computer_toolset_20260801` toolset is declared instead. On Bedrock's InvokeModel API, the tool's beta value travels in the request body, inside the `anthropic_beta` array:

```json
{"anthropic_beta": ["computer-use-2025-11-24"]}
```